`Anthropic::MessageCreateParams` is the full Params class for `anthropic.messages.create` in the Anthropic Ruby SDK. An instance holds the request's parameters, such as `max_tokens`, `messages` and `model`. Ruby's double splat operator, `**`, expands that instance into the call, which is equivalent to passing the same keywords directly.

```ruby
anthropic = Anthropic::Client.new
params = Anthropic::MessageCreateParams.new(
  max_tokens: 1024,
  messages: [Anthropic::MessageParam.new(role: "user", content: "Hello, Claude")],
  model: Anthropic::Model::CLAUDE_OPUS_5_6
)
anthropic.messages.create(**params)
```